**We deliberately skipped `version` in our `predefined_agents` entries so the lead agent would pick up worker improvements automatically. It hasn't. Why not?**

Skipping `version` doesn't create a floating reference. In Claude Managed Agents (beta), a `predefined_agents` entry without `version` is set to the listed agent's latest version at that moment, and it stays there. Versions of the worker created afterward aren't followed.

The moment in question is when the lead agent was created, or the most recent update to the lead agent that included the list. To move to the worker's current version, update the lead agent and include the `predefined_agents` list in the request. Entries that omit `version` are then set to whatever is latest at that time, and are fixed again from there.